**Q: We've got an older PHP project on an early Anthropic SDK release, and I'm curious how far we'd need to upgrade for Claude Opus 4.5 or Agent Skills. Was that all one release?**

Yes, both arrived in version 0.4.0 of the Anthropic PHP SDK (anthropic-sdk-php) on 2025-11-24. That release added support for Claude Opus 4.5 and Claude Sonnet 4.5, along with Agent Skills, Effort, advanced tool use features, autocompaction and Computer Use v5.

It also added context management features, including the ability to clear thinking, plus documents in tool results and the `web_fetch_20250910` tool. Plan for some code changes, since 0.4.0 was a breaking release: it redesigned client methods, exposed services and service contracts, and removed `toArray()` in favour of `toProperties()`.